A developer on a payer's data team wants to know whether the helper that re-reads unfinished contracts could wipe the findings database. In the contracts skill of Anthropic's Claude for Healthcare plugin, that helper is the `documents-reader-mcp` reader agent, and it gets exactly five engine tools because it processes untrusted text. They are `find` and `coverage`, its only writes, plus `doc_search`, `doc_text` and `shard_prompt` for the no-shared-disk path. It has no `sql`, `write` or `drop`, and neither tool that accepts a directory. This allowlist replaced an earlier wildcard that granted all of them. The restriction holds only when the plugin's own reader agents spawn, so the sweep instructions refuse to substitute a general agent if the readers are missing; a substitute would carry none of these limits.